`claude import` is a Claude Code command that carries over configuration such as MCP servers, `CLAUDE.md` files, skills, commands and subagents. It is controlled by a feature flag that Claude Code fetches from Anthropic and caches on disk. When the cached value of that flag is off, the import doesn't start; the command exits with code 1 and prints:

```text
`claude import` is not yet available in this build. Run `claude` and use /mcp or edit ~/.claude/settings.json directly.
```